A developer on a university library's help desk bot has a pile of keyword rules: "open" triggers an hours lookup, and "available" triggers a catalogue lookup. Students keep phrasing questions in ways that the rules miss.

Tool use with Claude on Amazon Bedrock moves that judgment to Claude. Tools connect Claude to external data sources, and the second step of the flow is the tool request. After the library's server sends a student's question along with instructions on how to get extra data, Claude analyzes the question and asks the server for the specific external data it needs. In code, this step corresponds to the ToolUse part, which the developer has to handle. The server then runs code to fetch the requested information and returns it, so that Claude can answer the student.